**The `compliance_local_session` object**

`"compliance_local_session"` is the `type` value of a local session object in the Claude Compliance API. Besides `type`, the object has nine fields. `id` identifies the session. `created_at` and `updated_at` are the timestamps of its first and last retained inference calls. `organization_uuid` and `workspace_id` say where it belongs, `product_surface` names the product it ran in, and `user` is the authenticated user. `tags` holds the tags of the latest retained call, and `truncated` flags a session with more calls than the service can return.